An agent that only observes can report a production incident, while an agent with write access can also fix it. The Claude Agent SDK recipes in anthropics/claude-cookbooks make that move from read-only observation to read-write remediation by building an incident responder that works autonomously through the whole lifecycle: investigating the incident, finding the root cause, applying a fix and writing up the post-mortem. This is the foundations-sequence recipe numbered 03, called "The Site Reliability Agent," found in `03_The_site_reliability_agent.ipynb` with supporting code under `site_reliability_agent/`.